The usage dashboard of a site reliability engineer went blank on the day the team's self-hosted Claude Code sessions moved behind a proxy. Her collector had been receiving telemetry over gRPC.

gRPC clients fail through the self-hosted Agent Proxy (public beta), and Claude Code's `grpc` telemetry export is one of them. Exporting over HTTP takes two variables and one permission. She sets the protocol to `http/protobuf` and the endpoint to her collector's HTTP endpoint:

```bash
OTEL_EXPORTER_OTLP_PROTOCOL=http/protobuf
OTEL_EXPORTER_OTLP_ENDPOINT=<your collector's HTTP endpoint>
```

She then allows `POST` to the collector's host and port in a Claude Tag bundle that applies to these sessions. A bundle is a named set of access, such as connectors and allowed domains. That step matters because a request to a host that no bundle or directly added connector or domain allows is refused.